More than 700 actions in GoHighLevel, spanning contacts, conversations, calendars, deals, workflows, invoices, emails, social posts and other areas, make up the full set of MakeBox tools for that platform. The Claude marketplace listing of one plugin states that its users receive this entire set along with task handling. That plugin is Task Manager for GoHighLevel, and the figure is the listing's own claim.